Results that come back in a stable, server-defined order, whatever sort parameters the client sends, are the behavior that Claude Managed Agents introduced for memory listings on July 2, 2026. On `GET /v1/memory_stores/{memory_store_id}/memories`, the `order_by` and `order` parameters were ignored once a request opted in. A job that was halfway through a listing could not carry on with its stored cursor after opting in, and had to begin paging again from page one. The opt-in was the beta header `agent-memory-2026-07-22`.